**Paired start and result tools in Datarails FinanceOS**

The Datarails FinanceOS connector, which gives Claude read-only access to a company's financial data, includes paired start and result tools for two operations: aggregations and distinct values. Each tool comes in a `by_alias` form and a `by_id` form, for eight tools in total.

Aggregations:

```
start_aggregation_by_alias
start_aggregation_by_id
get_aggregation_result_by_alias
get_aggregation_result_by_id
```

Distinct values:

```
start_distinct_values_by_alias
start_distinct_values_by_id
get_distinct_values_result_by_alias
get_distinct_values_result_by_id
```